**Q: I spotted Datadog Agent Observability while browsing the Claude Marketplace. What kind of product is it?**

Datadog Agent Observability is an AI observability product, meaning a tool for seeing how AI agents behave and perform while they run. Its Claude Marketplace listing files it under AI Observability and labels it "Powered by Claude." Datadog pitches it with the line "Ship and run production-grade AI agents with confidence across your entire app stack." That pitch covers two stages of an agent's life, getting it shipped and then operating it in production, and it extends to the whole application stack around the agent.